**Q: Odd one. I was typing my first message in Claude Desktop while the page was still loading, flipped to another window to change organizations, came back, and my text was gone and nothing had been sent. Did the app glitch?**

No, the app did that on purpose. Claude Desktop v6.28899.2 (2026-11-19) changed the handling of text typed while a page is loading: the text was cleared if you switched organization in another window. A first message that was waiting to send wasn't sent either, and a notice appeared to say so. You'll need to type the message again. To avoid retyping, switch organization first and write your message afterward.